**Putting institutional knowledge to work in Claude Code**

An organization that wants its policies applied in daily engineering work needs them written out explicitly, kept under version control, used widely, and revised in one place whenever the policy moves. The mechanism that provides all four in Claude Code is the skill, a folder containing a `SKILL.md` with instructions. Claude Academy's AI-native SDLC playbook describes skills as the way institutional knowledge becomes operational.